A newly issued hold leaves two records in its matter's folder: the notice as a Word document and a dated history entry. The entry, titled "Legal hold issued" and appended to `history.md`, records who the custodians are, a one-line scope summary and when the next refresh falls. The document is produced through the `docx` skill at this path:

```
~/.claude/plugins/config/claude-for-legal/litigation-legal/matters/[slug]/legal-hold-v1.docx
```

Both are written when `/legal-hold` runs with `--issue` in Anthropic's litigation-legal plugin, part of the claude-for-legal repository.